A safety refusal under Claude structured outputs is delivered as a normal HTTP 200 response whose `stop_reason` is `"refusal"`. Supported models such as `claude-opus-5-6` keep their safety and helpfulness properties when a schema is supplied. The refusal message therefore takes precedence over schema constraints, and the output might not match the schema. The tokens that were generated are billed.